**Pairing session: reading the control flow of a tool-enabled Claude chatbot**

Two developers review the Python `ChatBot` class from Anthropic's customer support example, starting with the method that calls the Claude API.

```python
def generate_message(self, messages, max_tokens):
    try:
        response = self.anthropic.messages.create(
            model=MODEL,  # "claude-opus-5-6"
            system=IDENTITY,
            max_tokens=max_tokens,
            messages=messages,
            tools=TOOLS,
        )
        return response
    except Exception as e:
        return {"error": str(e)}
```

**Junior:** Where does `self.anthropic` come from?

**Senior:** The constructor sets it to `Anthropic()`, and `load_dotenv()` has already run at the top of the module. `IDENTITY` is the identity prompt and `TOOLS` is the list of tool definitions. The caller passes `max_tokens=2048` every time.

**Junior:** How many times does one customer message reach this method?

**Senior:** Once or twice. The other main method, `process_user_input`, inspects the last content block of the first response:

```python
if response_message.content[-1].type == "tool_use":
    tool_use = response_message.content[-1]
    func_name = tool_use.name
    func_params = tool_use.input
    tool_use_id = tool_use.id
```

A `tool_use` block is Claude asking the application to run a tool. Once the application has run it and appended a `tool_result` message, it calls `generate_message` a second time.

**Junior:** Does the second request drop the tools?

**Senior:** No. It goes through the same method, so `system` and `tools` are identical, and only the history is longer. The follow-up text is saved as an assistant message and returned to the customer.

**Junior:** What happens when the API call throws?

**Senior:** The `except` clause returns a dictionary with an `"error"` key. `process_user_input` looks for that key after the first call and again after the follow-up, and it returns an error message string in place of a reply.